**Our deploy script uses the `ant` CLI and our app uses the Claude SDK. Do we have to configure federation twice?**

*I assumed each tool had its own settings format for Workload Identity Federation.*

They share one. Workload Identity Federation (WIF) exchanges a JWT from your identity provider for a short-lived Anthropic token, and its parameters can live in a profile. A profile is a named configuration file, and both the SDK and the `ant` CLI read it. Write the federation parameters once and both tools can use them.

Profiles also keep those parameters out of your code. You can ship them inside a container image, or keep one profile per environment and switch between them with no code change, for example by setting `ANTHROPIC_PROFILE` to `staging-profile`.